Highly regulated industries, national security applications, and AI agent deployments where a breach would have severe operational or financial consequences need more than typical enterprise controls, and so do organizations whose threat model includes sophisticated adversaries. For these cases Anthropic's "Zero Trust for AI Agents" sets the Advanced tier as the baseline. Anthropic treats Advanced as aspirational for most other organizations, which it expects to find the lower Enterprise tier's controls sufficient for their risk tolerance.